`max_tokens` can run out on Claude Sonnet 5.6 before the answer begins, since thinking counts toward this Claude API output limit. The risk is greatest at `max`, the highest level of effort (the setting for how many tokens Claude spends). There are two fixes: lower the effort level, or raise `max_tokens`, up to 128,000 tokens. When the limit is large, stream the response.